# Change Review: DNS Plan for Claude SSO Domain Verification

**Proposed change.** To prepare single sign-on (SSO) for our Claude Enterprise plan, verify `example.com` (managed in Okta) and `example.org` (managed in Google Workspace) in one organization. Retype the value visible on the setup screen into the existing TXT record at `www.example.com`.

**Comment 1: two Identity Providers.** One Claude organization can verify several domains, but a single Identity Provider (IdP) must manage all of them. Domains from separate IdPs in the same organization are not supported, so this pairing cannot go ahead as written.

**Comment 2: do not retype.** The value begins with `anthropic-domain-verification-` and extends past what the box displays. Use the copy button to get all of it and paste it unchanged, since it is case-sensitive.

**Comment 3: do not overwrite.** Create a new TXT record next to the existing ones instead of replacing any of them.

**Comment 4: wrong host.** The record's domain has to match exactly what is entered during verification, including any subdomains. We are entering `example.com`, so the record belongs at that root and not at `www.example.com`. If the domain stays Pending after propagation, confirm with a tool such as DNSChecker that the record appears for `example.com`. A missing record may be at the wrong host or still propagating.

**Comment 5: access.** The plan names nobody who can reach both the DNS settings for our email domain and the IdP, and setup needs both. If you lack permission to manage Claude or company DNS settings, contact our IT Administrator.